Anthropic's tunnel certificate API, currently in beta, is the interface that the setup component of a Claude Enterprise MCP tunnel stack uses to add its certificate authority (CA). Code that you write can call it with a setup token, in which case this header is required on the request:

```
anthropic-beta: mcp-tunnels-2026-06-22
```

The setup token is the credential that permits adding, viewing, and revoking the tunnel's CAs.